**When a long reply stops midway in Claude Code**

A long answer can be cut off because it has hit the output token limit. Claude Code once reported this situation with an error message. The replacement behavior, in which Claude picks up and carries on by itself after the cutoff, shipped on January 7, 2026 as one of the improvements in Claude Code version 2.1.0.